**Is Claude Sonnet 4.5 still available?**

*I wanted Claude Sonnet 4.5 because it tracks its remaining context. A friend says it's retired everywhere. Is that right?*

Your friend is right about part of it. Claude Sonnet 4.5 is retired on Anthropic-operated platforms. Partner-operated platforms decide their own retirement schedules, so the retirement on Anthropic's side doesn't tell you the model's status with a partner. Anthropic's Model deprecations page lists the retirement date and the recommended replacement. The ability you were after is context awareness, meaning the model follows its remaining context window during a conversation and manages tasks against the space left. Claude Haiku 4.5 is the only other model that has it.